**Q: Am I right that unit tests importing our internal functions can't be used to check parity in a Claude Code Migration Kit migration?**

Yes. The kit's 00b judge-setup prompt requires the judge, the harness that compares the original code with the port, to run against both implementations through the same external interface. That interface can be a CLI, HTTP, file I/O or an exported API. It must never go through source-language internals.

The reasoning is practical. A test that imports an internal function dies with the old language and cannot see the new code, so it has no way to judge anything about the port.